A freelance developer joined a museum's organization on Claude Platform to draft audio-guide scripts with a command-line tool that only he runs. He'd like a credential that can do what he is allowed to do, and the museum would like it to end along with his contract.

A personal API key behaves this way. It is the type of Developer API key made in the Claude Console by choosing yourself in the **Linked account** setting. The key acts as you, with your roles. It works either in one workspace or in the workspaces where your role allows API use, depending on its scope.

The key's life is tied to the person's membership: it stops working when you leave the organization or are removed from it. Once the museum removes the freelancer, his key no longer calls Claude.